**The `allowManagedModsOnly` option**

`allowManagedModsOnly` is an option on Claude Code's built-in guard, a policy mod loaded ahead of every mod a user installs. Setting it stops user-installed mods (plugins that run code inside Claude Code) from loading. It belongs in managed settings under `pluginConfigs`, keyed by `cc-plugin-sec-default@builtin`:

```json
{
  "pluginConfigs": {
    "cc-plugin-sec-default@builtin": {
      "options": {
        "allowManagedModsOnly": true
      }
    }
  }
}
```

Claude Code ignores this option in user, project, local, and `--settings` files. If someone sets it in one of those, the managed value still applies.